**Q: Out of curiosity, when I run `/statusline` in Claude Code, or Claude reads a web page, is that my main model doing the work?**

Not necessarily, because Claude Code has built-in helper agents for both jobs. Running `/statusline` to configure your status line uses the statusline-setup agent, which runs on Sonnet.

Reading web pages goes to the web-fetch agent, but only in a session that uses this subagent. It runs on Haiku, and when it can't use Haiku, it runs on the model of the conversation that starts it. So web-fetch may end up on your conversation's model as a fallback, while statusline-setup is assigned Sonnet.